**We moved to a different GCP project and region. How do I update Claude Code's Agent Platform config without starting from scratch?**

Run `/setup-vertex` in Claude Code. Once you have signed in through Google Cloud's Agent Platform (formerly Vertex AI), this command reopens the setup wizard whenever you like. In it you can change your credentials, project, region, or model pins.

Your existing pins are the starting point: the model pin step begins from the models you currently have pinned. Keep in mind that the GCP-side prerequisites are per project, so the new project needs Google Cloud's Agent Platform API enabled and access to the Claude models you want. Model availability also varies by location, so check that the new region supports your models.